`disableAutoUpdates` in the Mac's configuration profile is half of the remedy for the administrator-credentials update prompt on a Mac that several people use, where the Claude Desktop `.pkg` doesn't stop the message for everyone.

```xml
<key>disableAutoUpdates</key>
<string>true</string>
```

The other half is a Claude for Government tenant administrator turning on and locking **Block automatic updates** for a directory group that includes those people. Before choosing the group, check how settings apply to someone who belongs to more than one group. The agency must then deploy each new version itself, to every Mac and Windows computer that the group's members use.